**How sandboxed package managers find their settings on Windows**

Just two files sitting directly in the profile directory can be read from the sandbox: `.npmrc` and `.gitconfig`. Maven, pip, NuGet, Gradle and git reach their settings in `.m2`, `%APPDATA%\pip`, `pip`, `%APPDATA%\NuGet`, `.gradle`, `.config\git` and `.config\pip`. Python's user site-packages in `%APPDATA%\Python` and pyenv-win's Pythons in `.pyenv` are readable too. Everything else in `.config` remains unreadable, while credential stores beneath `.config` and `.gradle` are denied. This access comes from the user-profile read grant of Anthropic Sandbox Runtime (srt) on Windows (alpha).